A piano rental shop's back-office tool completes rental agreements, and its instructions say only "use the fill script." They never mention which arguments the script takes or in what order.

Within an Agent Skill, a folder pairing `SKILL.md` instructions with executable scripts, each utility script is best documented with its purpose and the exact command. An example PDF form Skill does this for `fill_form.py`, the script that applies field values to a PDF:

````markdown
**fill_form.py**: Apply field values to PDF

```bash
python scripts/fill_form.py input.pdf fields.json output.pdf
```
````

The command passes three paths in order: `input.pdf`, `fields.json` and `output.pdf`. Claude can run it through bash without loading the script's contents into context, so only its output consumes tokens. The shop's developer gives the shop's own fill script an entry in the same format.